The Zoom classic OAuth scopes `iq_conversation:write` and `iq_conversation:write:admin` are associated with Zoom IQ's file upload APIs. Three of them appear under each scope in `classic-scopes.md`, the OAuth reference of the Zoom plugin in anthropics/knowledge-work-plugins: Upload IQ file, Upload iq multipart file, and Initiate and complete a multipart upload. The first two are also listed in versions marked [Deprecated], while Initiate and complete a multipart upload appears only once per scope.